**Fast mode across four Opus versions**

Fast mode is requested with this parameter:

```
speed: "fast"
```

After July 24, 2026, the result depended on the model. Claude Opus 4.7 (`claude-opus-4-7`) lost fast mode that day and returned an error for such requests. Claude Opus 4.6 falls back to standard speed when given the same parameter. Claude Opus 4.8 and Claude Opus 5 were the migration targets for anyone wanting to keep fast mode. Claude Opus 4.7 stayed available at standard speed.